**Q: I'm new to this, but I figured the impact of agentic coding only shows up in delivery speed, not in how people work. Is that right?**

That view is too narrow. Anthropic's guide "Scaling agentic coding across your organization" lists two measures that concern how people spend their time and work together. Developer satisfaction surveys capture reduced time spent on repetitive tasks and increased time spent on more thoughtful design work. Cross-team collaboration shows up as less reliance on developers to prototype and test products before deployment. The guide places these two alongside sprint throughput, time-to-completion, migration acceleration and onboarding speed, and it says teams are using both quantitative and qualitative ways to quantify agentic coding's impact.